The Binder Gauntlet guide, for Anthropic's Claude Code skill that designs de novo miniprotein binders, names four cases it does not suit. It is not for anyone who wants a sequence to order without reviewing the models. It does not fit targets that lack an experimental structure of the domain of interest. Antibody and peptide design fall outside it because they use different tools. It also excludes any target or purpose outside the user's declared use case.